**Must both keys be disabled to cut off Sealed Safety Data?**

*Q: Our Claude Platform workspace has a customer-managed key and writes to our own bucket. My guess is that Anthropic loses the ability to decrypt Sealed Safety Data only when the bucket's key is disabled too. Correct?*

No. The customer-managed key (CMEK), the key attached to the workspace, is sufficient here. Anthropic encrypts Sealed Safety Data content under that key before it writes to your bucket, and the bucket's key is a second layer that your storage service adds afterward. Once the customer-managed key stops working, Anthropic can't decrypt that stored content, whatever state the bucket's key is in.

Transcripts and Safety Cases are different: only the bucket's key encrypts them.